An oversized noise floor is a reason to pause before hill-climbing a Claude-powered app on an eval. The noise floor is the paired-difference confidence interval half-width on the target metric. When it exceeds either the headroom (ceiling minus baseline) or the smallest improvement worth acting on, the edit-and-rerun loop cannot demonstrate a real in-scope win, however good the edits are. Three remedies apply before the loop starts: more reps, more cases, or a finer-grained metric.